The Agent Battle dry run is a pre-event test that the HOST.md runbook asks the host to perform for Anthropic's Claude Managed Agents Minecraft workshop. On their own laptop, disconnected from any corporate VPN, the host acts as a participant and follows steps 1-4 of `README.md`. Two signs show success: the host reaches `▸ ready`, and their bot appears in the "Connected bots" table of the admin panel. Both should happen within about 2 minutes.